**`reason` body parameter**

`reason` is an optional body parameter of Rotate Tunnel Token (`POST /v1/organizations/tunnels/{tunnel_id}/rotate_token`), the beta Claude Admin API endpoint that issues a fresh token for an MCP tunnel. It accepts a string or null, with a maximum length of 1024. The value is free text explaining the rotation, recorded for audit and captured for operational context. The endpoint is deprecated in favor of `/v1/tunnels` on the Claude API and will be removed after a migration window.